**Two AWS routes for Claude agents**

Teams running Claude agents on AWS have two platforms to pick from, and the two differ. Amazon Bedrock offers the Managed Agents beta with a reduced feature set and a different SDK client, and it has no self-hosted sandboxes. Claude Platform on AWS, like the first-party Claude API, has both Managed Agents and self-hosted sandboxes in beta. Neither feature exists on Microsoft Foundry or Google Cloud Vertex AI.